Choosing the wrong integration type makes every later step of a Zoom Team Chat build fail, the partner-built Zoom plugin's preflight runbook warns, and confirming the type is its first check. An app that uses client credentials and `/v2/im/chat/messages` is a bot-type integration on the Chatbot API. One that relies on user OAuth and the `/v2/chat/users/...` endpoints is a user-type integration on the Team Chat API.